**Q: The networking team asked me what our Claude Enterprise MCP tunnel needs, and the word "proxy" keeps confusing me. What do I hand them?**

Give them the network requirements. For MCP tunnels in Claude Enterprise, these cover hostnames, ports, and forward proxy settings.

Tunnel configuration is a separate topic, covering proxy settings and the values of the Helm chart. "Proxy" also names a part of the tunnel itself: in the current release, the proxy image is `tunnel-gateway`.

So hostnames, ports, or a forward proxy point you to https://platform.claude.com/docs/en/agents-and-tools/mcp-tunnels/claude-enterprise/network-requirements. Proxy settings or chart values point you to https://platform.claude.com/docs/en/agents-and-tools/mcp-tunnels/claude-enterprise/configuration.